`/schedule` is the command named for creating a first routine in the description of the Code with Claude session on building a proactive agent workflow with Claude Code. Routines, as that description puts it, turn Claude Code into a proactive teammate. Attendees were promised that they would "leave one /schedule command away" from their first routine.

```
/schedule
```